`error.details.error_code` sits inside the standard Claude API error body and identifies why the beta Admin API member sign-out (`POST /v1/organizations/users/{user_id}/sign_out`, Claude Enterprise) failed. The body also has `type` set to `"error"`, `error.type`, `error.message`, and `request_id`. An attempt on the primary owner produces this response, with `invalid_request_error` as the error type:

```json
{
  "type": "error",
  "error": {
    "type": "invalid_request_error",
    "message": "...",
    "details": {
      "error_code": "cannot_sign_out_primary_owner"
    }
  },
  "request_id": "req_018EeWyXxfu5pfWkrYcMdjWG"
}
```